An administrator tallying which configuration the organization's key protects on Claude Platform should leave out one group: the name, endpoint URLs, and request headers entered for a telemetry destination. Anthropic's key, not the customer's, encrypts them. These are OpenTelemetry destination settings, and setting up customer-managed encryption keys (CMEK) doesn't bring them under the customer's key.